A null name and email address on an effective spend limit row do not prove that the account was deleted, since an unavailable account produces the same nulls in `name` and `email_address`. The `deleted` flag separates the cases, because it is true only for deleted accounts. These fields belong to the user form of `actor` in responses from `GET /v1/organizations/spend_limits/effective` (beta Claude API, Claude Enterprise only). The other form of `actor`, type `scoped_api_key_actor`, represents a scoped Admin API key acting for the organization and carries `scoped_api_key_id`.